A developer used to setting `budget_tokens` by hand is working in extended thinking, a manual mode of earlier Claude models. On Claude Mythos 5 the control is different: the effort parameter guides the model, starting from `high` by default on the Claude API, and the model settles the amount of thinking. This mode is always on for Mythos 5, and its name is adaptive thinking.